Routers and fallbacks, components that send a conversation to a different model partway through, need a check when Claude Haiku 5.5 joins a Messages API setup. The rule for them is to keep sending the conversation's whole history after each move between models. Some switches drop the conversation's reasoning, though not all do. This item applies to migrations from every earlier Haiku model, including Claude Haiku 4.5.